The **Plugin security scanning** setting is located in claude.ai under **Organization settings**, on the **Policy settings** page (https://claude.ai/admin-settings/plugins/policy). Claude Enterprise organizations turn it on to get automated security scanning of custom Skills in claude.ai and Claude Cowork. Its effect runs forward only: Skills that members upload or edit in claude.ai or Cowork afterward are scanned, while scanning doesn't apply to Skills that were already in the organization when it was turned on.